**Reminder emails sent to people who did nothing wrong**

A software vendor's helpdesk bot emails employees who upload a document to Claude without first classifying it in Microsoft's tools. Several people replied with screenshots showing that their files were marked.

The bot fires whenever `purview_sensitivity_labels` is missing. In the Compliance API, this field reports Microsoft Purview sensitivity labels and is in beta for Claude Enterprise organizations. No field, or `null`, means only that Anthropic recorded no answer. The causes include an organization that doesn't get labels, an upload from before labels were on, and some ways of adding a file.

A file without the field can still have a label, and the Activity Feed might show it. The bot should record these files as unknown, check the upload activity in the feed, and send no reminder on the basis of a missing field.